**Q: Our app's Claude API bill keeps climbing and I don't know where to start cutting. Does Claude Code have anything for this?**

Try `/claude-api cost-optimize`, which Claude Code 2.1.247 (August 26, 2026) added.

```text
/claude-api cost-optimize
```

It profiles the Claude API spend of an existing project and then works through cost levers one measured change at a time. The levers named at release were caching, token hygiene, batch, effort, and model choice.

The command belongs to the `/claude-api` skill, which the same release updated with Admin API coverage. That coverage included organization members, invites, workspaces, API keys, rate limit reports, workload identity federation, and CMEK, so the skill is also relevant if you handle those Admin API areas.